Invoices for a catering quote assistant on Claude Opus 4.5 show input charges rising faster than the visible chat explains. Clients send short revisions ("make it 80 guests"), and Claude thinks through each one.

Claude Opus 4.5 is among the models on which the Claude API keeps thinking blocks, the reasoning from previous assistant turns, by default. Those tokens appear on the bill in two ways. They are billed as output tokens once, when generated. The kept blocks then become part of later requests' input and are billed as input tokens, like the rest of the conversation history. They also occupy the context window like any other input tokens.

Reasoning from the first revision is thus part of the input for the second, third and later ones. The developer can include it in the cost model or remove it with thinking block clearing.